Priya runs a small travel agency and keeps a trip-research agent defined in Terraform. She wants a say before the agent opens any web page, and she needs to know where that choice lives in the configuration.

In the Anthropic Terraform provider, the `anthropic_beta_agent` resource defines a Claude Managed Agents agent. Its `web_fetch` tool, the one that fetches URLs, has a block at `tools.agent_toolset_20260401.configs.web_fetch.permission_policy`. This block controls whether web_fetch tool calls are auto-approved or require confirmation. It has three optional attributes: `always_allow`, `always_ask` and `auto`.

The schema lists no nested fields for any of the three, so Priya has nothing to fill in beyond naming the one she wants. Inside her `web_fetch` configuration she writes it as an empty object:

```terraform
permission_policy = { always_ask = {} }
```

The provider is in public beta, and breaking changes may require updates to her configuration.